**How to verify that HIPAA is enabled for a Claude Enterprise organization**

To confirm that an Enterprise organization is set up to handle protected health information (PHI) through Claude in accordance with HIPAA, open organization settings and look at the HIPAA Compliance section. The confirmation is a checkmark, and its absence means HIPAA is not enabled. Claude Code and Cowork are a separate matter: enabling HIPAA doesn't by itself put them under the Business Associate Agreement (BAA), so the Primary Owner also has to apply their HIPAA configuration.